**Where the values are edited when Argo CD manages the tunnel**

Helm and `kubectl apply` installs of a Claude Enterprise MCP tunnel take their edits in `values.yaml`, whereas the Argo CD steps place them in the Application. Change the values there and start a sync by hand. To follow the result on an install named `mcp-tunnel`, first run `kubectl -n mcp-tunnel rollout status deployment/mcp-tunnel`, and afterward list the pods with `kubectl -n mcp-tunnel get pods -l app.kubernetes.io/component=gateway`. Those three stages make up the Argo CD method for applying a change.